Skills leave content in both kinds of session transcript that Anthropic's Compliance API returns. In a remote session, one run in the cloud, skill content appears in the transcript. In a local session, one run on a user's machine, skill content appears when the client sends it as message content, and the transcript does not distinguish it from other user text.